An organization with services spread across AWS Bedrock, Kong, Apigee, Google Vertex and other platforms may want them surfaced without cataloging each one manually. MuleSoft's listing in the Claude marketplace says its MCP (Model Context Protocol) server does this automatically. The four platforms named are followed by "and more", so the list is not presented as complete. The feature of the MuleSoft MCP server responsible for this work is called Scan.